**Why is `vault_ids` empty in the daily-brief deployment? Can't I just point it at `vault.yaml` the way the agent and environment are referenced?**

You can't, because a Claude Managed Agents deployment takes vault IDs in `vault_ids` rather than a file reference. The vault is the credential store, and in the daily-brief quickstart (anthropics/claude-quickstarts) it is defined in `vault.yaml` and holds the Slack and GitHub credentials. The quickstart ships its deployment with an empty list:

```yaml
vault_ids: []
```

The list gets filled during setup. After `ant apply` creates the vault, the script `agents/setup.sh` takes the vault's ID from `claude-lock.json` and writes it onto the `vault_ids` line of `agents/daily-brief/deployment.md`. An empty list in the repository copy is therefore expected.